# Why an entry for `review` leaves `/code-review` unchanged

Someone who adds `"review": "off"` to Claude Code user, project or local settings in the hope of hiding the bundled `/code-review` skill finds that skill unaffected. Although `/review` is an alias of `/code-review`, the key is read as the name of a skill actually called `review`. In those three settings sources, Claude Code compares `skillOverrides` keys with skill names and nothing else.